CHAT and TIMELINE are two Zoom cloud recording file types that hold neither audio nor video. The File Types Reference in the Recording & Transcription guide of the partner-built Zoom plugin for Claude describes CHAT as a .txt file containing chat messages and TIMELINE as a .json file containing meeting timeline events. Both appear among the six types in that table.